A developer running a furniture store's order-help chatbot keeps a spreadsheet of settings she has tried by hand: a cheaper model one week, a shorter prompt the next. She wants the experiments automated, but she worries that a tool left alone will burn through her evaluation money before she sees what it intends to do.

The `hillclimb` command in the Claude API skill fits this job. It performs an automated search across a workload's configuration, trying changes to effort, model and prompt text, and scores them against an evaluation set. Nothing is spent up front: the command asks four questions, lays out a plan, and pauses until she approves. In Anthropic's first tau2-bench retail search, the final question began with the size of one pass:

```
One pass over the full set is 114 cases x 1 rep on claude-opus-5, roughly 22 minutes.
```